One bucket fills two fields when Enterprise Frontier Safeguards (EFS) is turned on in a workspace already linked to a customer's user profile. In C# or Go, give `SafeguardsStorage` and `TranscriptsStorage` the same bucket. Java and PHP code does likewise with `safeguardsStorage` and `transcriptsStorage`. In the Claude Admin API's bucket-attach request itself, the two matching fields are `safeguards_storage` and `transcripts_storage`.